Comparing a pipeline's own record of uploads against what a Claude Enterprise organization holds may not produce an exact match. Extra plugins can be present because an administrator or a member added them in claude.ai. Anthropic-published plugins will be absent, because they are not inventoried, and their usage has to be read from the Analytics APIs. Both behaviors apply to the Plugins API list call, `GET /v1/organizations/plugins`.